A bike shop owner has a few minutes before opening and two questions: how much will this month's order cost, and how many parts are close to running out? The inventory-planner skill, part of Anthropic's small-business plugin, fixes the order of its buy list, the report of what to reorder, so that those two answers come first.

The list leads with the total dollar amount and the count of items about to stock out. Four groups follow, in this sequence: order now, order soon, slow movers, and anything with too little history to judge. Order now means an item's remaining cover is within its lead time plus a safety buffer. Order soon means stock is comfortable but the item belongs on the next cycle. Slow movers are items to clear rather than buy, and the last group holds items without a reliable sales rate.